A QA tester is checking that Claude, running the Zoom plugin from Anthropic's knowledge-work-plugins repository, sends each request to the right Zoom interface. She needs sample requests with a known correct destination.

The plugin's zoom-mcp skill supplies four prompts that should route to the Zoom REST API and not to Zoom MCP:

- "Create a 45-minute design review for next Tuesday."
- "Move my Q1 planning meeting to Friday at 3pm Pacific."
- "Delete the team sync meeting scheduled for March 10th."
- "Show me all my scheduled meetings for this week."

In order, these ask to create a meeting, move one to a new time, delete a scheduled one, and list the week's scheduled meetings. The last prompt only reads data, yet it still belongs to REST, since the current Zoom MCP surface exposes no deterministic tool for listing meetings, nor for creating, updating or deleting them.